Priya runs infrastructure for a logistics startup. She has just started a Linux VM that will carry traffic for her company's self-hosted Claude Code runners, and she is unsure where to write the rules about who may connect to it.

That VM hosts the self-hosted Agent Proxy (public beta), through which runners' sessions reach allowed hosts. Her cloud offers security groups, so the proxy's inbound rules belong there; the same goes for a cloud network firewall. The rules admit the listener port, 8443 in the examples, only from the runners' network or a TLS terminator in front of the proxy. SSH comes only from the network she connects from, port 8081 is optional for health checks, and all other inbound traffic is blocked over IPv4 and IPv6.

She should then check that no broad internal rule opens the listener anyway. A proxy in a Kubernetes pod has separate network access steps.